**Reusing one stored agent ID for every session**

Agents in Claude Managed Agents are persistent, so an application creates one during setup, stores its ID, and keeps agent creation out of the request path. Each request then starts a session that points to that agent and to an environment by ID. With the beta Go SDK, the stored agent ID goes in `OfString` of `anthropic.BetaSessionNewParamsAgentUnion` and the environment's ID goes in `EnvironmentID`, both passed to `client.Beta.Sessions.New`. Pinning an agent version takes the `OfBetaManagedAgentsAgent` variant (`OfBetaManagedAgentsAgents` up to SDK 2.16.0).

```go
params := anthropic.BetaSessionNewParams{
    Agent:         anthropic.BetaSessionNewParamsAgentUnion{OfString: anthropic.String(agent.ID)},
    EnvironmentID: environment.ID,
}
session, err := client.Beta.Sessions.New(ctx, params)
```